A developer who maintains a library-catalog search service bumps the `anthropic` Python package from 0.x to 1.x, and then notices that the CI matrix still tests on Python 3.9. That job no longer matches what the SDK supports, because `anthropic` 1.x has a minimum Python version of 3.10.

The upgrade therefore touches more than the dependency line. The `anthropic` requirement moves to 1.x in whatever pin style the project already uses, and the lockfile (`uv.lock` or `poetry.lock`, for example) is regenerated. The project's declared Python floor then rises to 3.10 or newer, and older interpreters leave the CI matrix. That floor change is best proposed as a separate hunk, since dropping a Python version is a decision for the project's owner. Before writing the pin, `pip index versions anthropic` confirms which 1.x releases are published.